**What Anthropic's buying agent is made of**

Anthropic's buying agent has a simple structure: a prompt, a handful of tools and Claude, running on Claude Managed Agents. The platform takes care of hosting, session management, tool orchestration and the agent loop. Carl Johnson, a sales development leader at Anthropic, wrote in September 2026 that this arrangement let the team put its time into the three things that are specific to selling, which he identified as the prompt, the tools and the knowledge base.